**`state.enabled` and `state.disabled` in `anthropic_compliance_settings`**

`state.enabled` and `state.disabled` are the two attributes nested under `state` in `anthropic_compliance_settings`, the data source of the Anthropic Terraform provider that reports whether the organization's Compliance API is turned on. Each is read-only and has the type Attributes. The nested schema for `state` lists them this way:

```
Read-Only:

- `disabled` (Attributes)
- `enabled` (Attributes)
```

Each of the two also has its own nested schema heading in the documentation, and no fields are listed under either one. The provider is in public beta.